Keeping a generated slogan short enough for a banner is a string length rule, and the Claude API does not enforce such rules in a schema built by the Claude PHP SDK. For structured outputs (replies conforming to a JSON schema), the limit reaches Claude only inside the property's description, where the SDK appends it. The actual check happens in the SDK, on the response. The `#[Constrained]` attribute's arguments that work this way for strings are `minLength` and `maxLength`.

```php
#[Constrained(maxLength: 40)]
public string $slogan;
```